Every Friday Kenji, an operations coordinator, copies rows out of his team's priorities tracker and pastes them into a file for his director. The tracker is a Claude artifact, an interactive page that Claude built for him. His coworkers also want somewhere to put site photos.

A Claude artifact can give people a file to save, like a spreadsheet or PDF of the entries. Kenji asks Claude for it: "Add a button that downloads this week's priorities as a spreadsheet." That button replaces his Friday copying. Having the artifact save entries in the first place needs a paid plan.

Files can go in as well. People in his organization who can edit the artifact can upload files to it, such as images, PDFs or spreadsheets saved as CSV. That covers the site photos for coworkers who have edit access.